**Worked example: a Zoom bot arrives before its user**

Suppose a Meeting SDK bot holds an OBF (On-Behalf-Of) token authorized by one attendee. According to the bot-authentication reference in the Zoom plugin for Claude (anthropics/knowledge-work-plugins), such a token ties the bot to a specific user present in the meeting. Zoom added it for accountability and transparency, so that an SDK app clearly belongs to a specific person in the meeting.

The bot calls `ZoomMtg.join` while the attendee has not yet joined. On SDK v6.6.10 or later, the call fails with the code `MEETING_FAIL_AUTHORIZED_USER_NOT_INMEETING`. The reference recommends retry logic for this case and gives an example:

```javascript
async function joinWithRetry(joinOptions, maxRetries = 5) {
  for (let i = 0; i < maxRetries; i++) {
    try {
      await ZoomMtg.join(joinOptions);
      return; // Success
    } catch (error) {
      if (error.code === 'MEETING_FAIL_AUTHORIZED_USER_NOT_INMEETING') {
        console.log(`User not in meeting yet. Retry ${i + 1}/${maxRetries}`);
        await sleep(3000); // Wait 3 seconds
      } else {
        throw error; // Different error, don't retry
      }
    }
  }
  throw new Error('Max retries exceeded - user never joined meeting');
}
```

If the attendee arrives after the second failure, the third attempt finds the user present and the function returns once the join succeeds. Each failure with that code costs a 3-second wait. An error with any other code is rethrown at once, with no retry. After the default 5 failed attempts, the function throws `Max retries exceeded - user never joined meeting`.

The dependence continues after a successful join: when the authorizing attendee leaves, the bot is immediately disconnected. A bot that had joined with a ZAK (Zoom Access Key) token would have needed no user present and would stay if the token's owner left.